Whether an agent must run with nobody watching, or the founder wants to experience the exchange as it happens, decides how an unwired connector gets mocked on Claude Managed Agents. Unattended runs and deployments call for the outbox mock, and that style is also the default choice. A founder who wants to feel the interaction live gets the custom-tool mock instead. These are the two mock styles that Anthropic's launch-your-agent Claude Code skill defines.